*A teammate reviewing my pull request says my self-hosted environment definition for Claude Managed Agents looks unfinished, because it has no package list and no network rules. Is she right?*

Your definition is complete. An environment is where a Managed Agents session runs, and one with `type: "self_hosted"` has a `config` holding only the type:

```json
{"type": "self_hosted"}
```

Your reviewer is probably thinking of the `networking` and `packages` settings, and neither of them applies to a self-hosted environment. Leave both out when you call `POST /v1/environments`. Managed Agents is in beta, so a raw HTTP request also needs the `anthropic-beta: managed-agents-2026-04-01` header, which the SDKs add automatically for environment calls.